**Q: Beyond leaving the pane unpinned, what else can cut Claude for Outlook off in the middle of a task?**

Four actions can still stop it. The first is pinning the pane while Claude is already working, which is why you should pin before sending a request. The second is opening a draft, whether a reply, a forward, or a new email. The third is switching folders. The fourth applies only if your organization blocks sensitivity labels: selecting an email whose label is blocked, or whose label cannot be checked. When one of these stops Claude, it does not resume on its own, so review what it already did and resend your request.